**An unfamiliar code in a marketplace check: is it serious?**

Severity can be judged without knowing the code. If validation could not examine the content at all, the code shows up in `manifest_error_code`. A plugin that synchronization would skip has its code on a `plugin_errors` entry. Anything on a warning means no reason to skip was found, as in this fragment of a Claude Enterprise Plugins API marketplace validation report:

```json
"plugin_warnings": [
  {
    "name": "release-notes",
    "warnings": [
      {
        "message": "plugin.json has unrecognized top-level keys: owners",
        "error_code": "marketplace_sync_plugin_unrecognized_keys"
      }
    ]
  }
]
```

These values are called report codes. Existing ones are stable, and more might be added later.